**Q: I only care about two meetings. How do I keep my Zoom WebSocket handler from processing everything else?**

Filter by meeting ID, a step that the Zoom plugin guide "Retrieve Meeting Details and Subscribe to Events" marks as critical in its WebSocket example. The handler reads the ID as `String(payload?.object?.id)` and returns without processing unless that ID is in a `Set` named `trackedMeetings`. A `trackMeeting` function fetches the meeting's details through the REST API and adds `String(meeting.id)` to the set. When `meeting.ended` arrives, the handler deletes the ID. The relevant lines are these:

```javascript
const trackedMeetings = new Set();

// in handleWebSocketEvent
const meetingId = String(payload?.object?.id);
if (!meetingId || !trackedMeetings.has(meetingId)) {
  return;
}

// in trackMeeting
const meeting = await getMeetingDetails(meetingId);
trackedMeetings.add(String(meeting.id));

// on 'meeting.ended'
trackedMeetings.delete(meetingId);
```